**Keeping automatic reviews after adding a policy**

To go on getting automatic pull request reviews from the Code Review agent once a GitHub repository has a Claude Approvals policy (a public beta feature of Claude Ship for Team and Enterprise plans), a rule that covers the changed files has to name the review classifier. This is needed in observe mode as well as under enforcement. In the rules of `.claude/approvals.yml` below, `paths: ["**"]` matches every file, and the last line names the classifier, `claude/code_review`, under `advisory`:

```yaml
rules:
  - purpose: "A change takes two people, and Claude doesn't approve."
    paths: ["**"]
    verdict: { claude: comments, seats: 2 }
    advisory: [claude/code_review]
```